Creating, reading, updating and deleting a Zoom Phone call queue each map to a different granular OAuth scope in the reference that comes with the partner-built Zoom plugin for Claude. Creation is `phone:write:call_queue` (Create a call queue), reading is `phone:read:call_queue` (Get call queue details) and deletion is `phone:delete:call_queue` (Delete a call queue), and each of those is given with an `:admin` or `:master` suffix. Updating is the exception among the four, since no `:master` scope is shown and `phone:update:call_queue:admin` is the only one listed for Update call queue details.